Priya runs long data-cleaning jobs with Claude, and she has taken to propping her laptop lid open on the train so the work isn't interrupted. Her code lives on a lab server that she reaches over SSH.

An SSH remote session in Claude Desktop makes the open lid unnecessary for most of this work. In such a session, the Claude Code engine, the process that carries out Claude's work, runs on the SSH host and not on the laptop. Claude can therefore keep working while the device sleeps, while the SSH link is down, or while Claude Desktop is closed.

Priya can start a task in the session and shut the laptop. Some cases still depend on the connection: certain tool calls need an answer from Claude Desktop, and some hosts end a user's processes at logout.